**Q: We use both the Messages API and Claude Managed Agents. Is `inference_geo` set the same way in each?**

It isn't. The parameter means the same thing in both, namely where model inference runs, but it lives in different places.

With the Messages API, you either include `inference_geo` on each request or let the workspace's default apply.

With Claude Managed Agents, you pin `inference_geo` in the agent's model configuration. That pin fixes the geography that serves model requests for sessions running that agent. A particular session can use something else if you override the value when you create the session. An agent that has no pin follows the workspace's default inference geo on each request.